Spotting a paused tool call and answering it are separate jobs, and a Java client of Claude Managed Agents imports one beta class for each. To recognize a call that waits on a decision, it needs `BetaManagedAgentsAgentEvaluatedPermission`. To send the allow or deny verdict back to the session, it needs `BetaManagedAgentsUserToolConfirmationEventParams`. The Anthropic Java SDK places the two in the same package.

```java
// answers the paused call
import com.anthropic.models.beta.sessions.events.BetaManagedAgentsUserToolConfirmationEventParams;
// detects the paused call
import com.anthropic.models.beta.sessions.events.BetaManagedAgentsAgentEvaluatedPermission;
```